**Prompted references compared with built-in Citations**

Anthropic's announcement of June 23, 2025 contrasted two ways of getting Claude to point to its sources: instructing it through a prompt, and using Citations, an API feature then offered for the new Claude 3.5 Sonnet and Claude 3.5 Haiku.

| | Prompt-based approach | Citations |
|---|---|---|
| What the developer does | Writes complex prompts telling Claude to include source information | Adds source documents to the context window and queries the model |
| How references appear | Through the prompt's instructions | Claude automatically cites claims inferred from the documents |
| Performance, according to Anthropic | Often inconsistent | Outperformed most custom implementations in internal evaluations |

Anthropic said that the older method often cost significant time in prompt engineering and testing. Citations was built to address the need behind that effort, which is verifying the sources of AI-generated responses.

Two sets of numbers accompany the comparison. The first comes from Anthropic's own internal evaluations, which showed the built-in citation capabilities increasing recall accuracy by up to 15%. That figure is an upper bound, and the claim of better performance covers most custom implementations rather than all of them.

The second comes from a customer. Endex uses Claude to power an Autonomous Agent for financial firms, and its CEO, Tarun Amasa, said: "With Anthropic's Citations, we reduced source hallucinations and formatting issues from 10% to 0% and saw a 20% increase in references per response." He added that this removed the need for elaborate prompt engineering around references and improved accuracy in complex, multi-stage financial research.